**Update Bundle Repositories after a deletion, transfer or organization rename**

Update Bundle Repositories, in the Claude Tag API (beta, Claude Enterprise organizations only), accepts a former name that something else now holds, provided you're allowed to add it, in cases that include these:

* The Bundle's repository was deleted or transferred, and another repository took its name.
* The entry is `owner/*`, and a different connected GitHub organization took that name.

Access goes to the current holder of the name. A renamed repository or GitHub organization missing from your list is removed from the Bundle by the same request.